A museum tracks its collection in an old desktop program that has no API, and volunteers retype loan records into it by hand. The museum's contract developer wants Claude Opus 4.8 to operate the program on screen, and needs to know which tool identifiers the model accepts.

Computer use is the Claude Platform capability for having the model operate a computer, and Claude Opus 4.8 supports it in two forms:

```text
computer_toolset_20260801   (toolset)
computer_20251124           (tool version)
```

Either identifier is supported on this model. For tasks inside webpages, Claude Opus 4.8 additionally supports the browser use tool, `browser_toolset_20260801`, but the collection program is a desktop application. For the screen images sent to the model, computer use on Claude Opus 4.8 works up to 2576px / 3.75MP, and internal testing found 1080p a good balance of performance and cost.